**Q: Do contractors need background checks for the Cyber Verification Program? And what if local law limits criminal checks?**

Contractors are included. Under Red Team Access and Specialized Access in Anthropic's Cyber Verification Program, every Approved User, meaning each person who performs or directly supervises the approved work, must have passed an identity check. Where it is lawful, each must also have passed a criminal-history check.

Where local law restricts criminal checks, identity, right-to-work, or employment verification is accepted. Government vetting or a clearance also satisfies the requirement, so a contractor who holds a clearance meets it on that basis.